# How to start the supplier escape chain in Claude for Manufacturing

This guide covers `supplier-escape-to-alternate-source`, Chain 5 of Anthropic's Claude for Manufacturing plugin. The chain carries a nonconformance traced to purchased material through `ncr-writeup`, then `root-cause-capa`, then `supplier-quote-request`, ending in a request for quotation (RFQ) for an alternate source.

**1. Ask for it.** The skill is intended for requests like these:

- "run the supplier escape chain"
- "a supplier caused this, find us an alternate"
- "supplier escape to alternate source"

A request in other words to source around a supplier who caused a defect also fits.

**2. Provide the nonconformance.** Inspector notes, an inspection export or a customer complaint can each serve. They may arrive in the conversation, through Microsoft 365 or as pasted text.

**3. Provide the drawing and specification.** These come as PDF. The three member skills read whatever else each of them needs.

**4. Use the connections you have.** No connector is required. Where Microsoft 365 and an ERP (Oracle NetSuite or Infor M3) are connected, the skill reads them. Without them, it runs on pasted findings, uploaded drawings and file exports.

**5. Review the first step's result.** `ncr-writeup` produces the nonconformance report (NCR), written against the requirement the part failed. It scopes the suspect quantity and places every part across the five containment locations. If containment finds parts at or past a customer, an escape notification is drafted automatically against its contractual clock.